A developer advocate demoed an internal code-review plugin on March 4, 2026, and wants to see how much it was picked up the next day. He would also like a comparison with a day from December 2025.

The first part is a job for the `date` query parameter of the Claude API's Get Plugin Usage endpoint. It names the single day to get plugin usage for, written as YYYY-MM-DD:

```
GET /v1/organizations/analytics/plugins?date=2026-03-05
```

The request needs an API key with the `read:analytics` scope. The day is a UTC day, so if his office is many time zones from UTC, it will not line up exactly with his local working day.

The December comparison is not possible through this endpoint, because `date` can be no earlier than 2026-01-01.